`ANTHROPIC_BASE_URL` should be unset before an `org:admin` OAuth token for Anthropic's Admin API is exported into a shell. If the variable names a proxy or gateway and stays set, that proxy or gateway gets the admin token. Unsetting has a side effect: the shell's calls skip the proxy or gateway from then on. After the admin work, set the variable again if it had a value, or close the shell.

```bash
unset ANTHROPIC_BASE_URL
export ANTHROPIC_AUTH_TOKEN=$(ant auth print-credentials --profile admin --access-token)
```